Content Mapping is one group in the Final Quality Checklist that the pitch-deck skill in Anthropic's anthropics/financial-services repository uses before delivering a populated investment banking PowerPoint template. It has four checks: every template section is populated with appropriate data, no `[bracket]` placeholder text remains, all source citations are included in footnotes, and footnote numbers (¹²³) have corresponding entries in the footnote's Notes line.